**Scoping key registration rights to one workspace**

*Can I let a team register encryption keys only for their own workspace on Claude Platform on AWS by putting the workspace ARN in `Resource`?*

A workspace ARN has no effect on these actions. The external key actions are `RegisterKey`, `GetKey`, `ListKeys`, `UpdateKey`, and `DisableKey`, and they manage your organization's customer-managed encryption key (CMEK) registrations under `/v1/organizations/external_keys`. All five are account-scoped, so the IAM statement for them should use `Resource: "*"`.

Attaching a registered key to a workspace is a different operation. It is authorized by `CreateWorkspace` or `UpdateWorkspace` in the `aws-external-anthropic` namespace, not by the external key actions.